A developer running a legal-research assistant sends long court opinions to Claude and wants to know how big each prompt is before submitting it. Her current trick is to divide the character count by four, and she has no idea how close that guess comes.

The Claude API has an endpoint built for this job: `count_tokens`, reached at `POST /v1/messages/count_tokens`. It returns accurate token counts against Claude models, so the guesswork can go. She sends it a model ID and the messages she plans to submit, then reads the number from `input_tokens`. With the Anthropic Python SDK:

```python
from anthropic import Anthropic

client = Anthropic()
resp = client.messages.count_tokens(
    model="claude-opus-5-6",
    messages=[{"role": "user", "content": open("opinion.txt").read()}],
)
print(resp.input_tokens)
```

The `model` value should be the one the assistant uses when it generates answers, because counts are specific to each model.